# Case study: a tutoring agent whose students answer slowly

A language school runs a tutor on Claude Managed Agents (beta) in a `self_hosted` environment. Students often take several minutes to reply, and the tutor keeps notes in a memory store attached to each session.

**Two setups, two behaviours.** A developer's laptop ran the `ant` CLI worker, while staging used the `cma-sandboxes` Helm chart. On the laptop the worker let go of quiet sessions after a minute, and staging held them far longer. The idle limit explains it: 60 seconds by default for the CLI (`--max-idle`) and for the SDK's `EnvironmentWorker` (`max_idle`; TypeScript: `maxIdleMs`; Go: `MaxIdle`), against 30 minutes for workers that the chart starts (`sandbox.idleTimeout`).

**No lesson was cut off.** Hitting the limit makes the worker finish with a session without ending it. A student's next message causes a worker, possibly a different one, to claim the session, and that worker downloads the memory stores again.

**Finding the notes.** A debugging script had hard-coded a path. The team changed it to read `mount_path` (Java, PHP: `mountPath`; C#, Go: `MountPath`) on the session's memory store resource. That field gives the full path of the store's local copy. Each store has its own `/mnt/memory/<store>/` directory, such as `/mnt/memory/user-preferences/`.

**Sync timing.** After moving to `EnvironmentWorker`, the team expected a sync every 15 seconds. That figure is the default of `memory_sync_interval` (TypeScript: `memorySyncIntervalMs`; Go: `MemorySyncInterval`), the shortest time between two syncs while the session runs. No timer drives it: the check follows each call to a tool that runs in the sandbox. The team also reviewed `memory_sync_deletions` (TypeScript: `memorySyncDeletions`; Go: `MemorySyncDeletions`), which decides whether files deleted locally are deleted from the store too.